Marcus runs operations for a ticketing service. The postmortem draft he got from Claude Cowork is usable, but it doesn't read like the write-up from last spring that everyone praised. It is also long, and he can't tell which claims need checking first.

Two small changes improve the next draft. First, he drops the write-up he admires into the working folder, the folder Claude reads its incident files from. With an example there, Claude matches its structure and voice. Second, he adds this phrase to the prompt:

```
flag anything you're not confident about
```

The flags tell him where to look first when he reviews the draft, so his attention goes to the uncertain points of the timeline or causal chain before the rest.